The head of operations at a design agency reads every list of product updates he receives, yet he still cannot decide which ones should change his plan for introducing Claude to more teams.

Anthropic described this problem on its page for the webinar "Claude Rearview Roadmap Review: November 2026." According to that page, Claude ships across chat, Cowork, Claude Code and the Claude Platform every month. Anthropic's stated reason for holding the webinar was that release notes "can’t tell you which changes matter for your org," while an organization's rollout plan depends on knowing what has changed and what matters the most. Its answer was a live session with the Anthropic product team, scheduled for November 19, 2026, from 1:00 to 2:00 PM PT, looking back at what shipped and what each change means for admins and users.